**Knowledge-wiki quickstart: what document sets can I pick besides the default?**

A tier is a sized set of SEC filings for the quickstart's worked example, a take-private deal. The default is `core`, with 8 filings, and there are four others:

- `quickstart` has 8 short filings around the deal.
- `mini` has 26 filings, yet less text than `core`.
- `standard` has 37 filings.
- `full` has all 42 filings from the deal window.

Note that `full` is not a superset of `core`: it leaves out the FY2022 annual report that `core` includes. You choose a tier when fetching:

```bash
python3 fetch_data_room.py --tier=quickstart
```